**LawVu in the Claude marketplace: an overview**

LawVu is a software platform for in-house corporate legal teams, the lawyers and staff who handle legal work inside a company. Its listing in the Claude marketplace carries the tagline "Operating system for in-house legal teams," and LawVu describes the product as a legal operating system that brings six functions together in one unified platform: matter management, contract lifecycle management, spend, intake, documents, and a knowledge base.

The listing offers an "Add to Claude" option that connects Claude to the operational data a legal team relies on every day. Once connected, a user can stay inside Claude and do three kinds of reading work against LawVu. The user can search for and retrieve matters and contracts by asking in natural language, can have Claude generate status summaries and reports, and can ask questions whose answers are grounded in the team's own internal legal knowledge base.

LawVu data does not have to be used in isolation. According to the listing, Claude can combine it with information from other systems the user has connected, with CRM and HR platforms named as examples, to support cross-system reporting and analysis.

Two statements in LawVu's listing govern what Claude can see and how its activity is recorded. Access is scoped to each user's own permissions and record access in LawVu, so what Claude reaches depends on who is using it. The listing also states that the connection provides a full audit trail.